A genealogy site is rolling out Claude Sonnet 5.6 gradually and keeps Claude Opus 4.8 ready as a rollback. Its developer asks whether a family-history thread can move in both directions without losing the reasoning so far.

Thinking blocks, the reasoning returned with earlier turns, travel one way here. Every Claude model reads blocks from Claude Opus 4.8, Claude Sonnet 5, Claude Haiku 4.5, and earlier Opus, Sonnet, and Haiku models, so the move to Sonnet 5.6 keeps them. Those earlier models read only each other's blocks, so after a rollback Opus 4.8 can't use what Sonnet 5.6 produced. Claude Opus 5 is barely wider: it reads that earlier group and itself.

A rollback still works. The API drops unusable blocks for that request without an error or a charge. Keep one full history, and Sonnet 5.6 reads its blocks again on return.